**Glossary for a multi-language team summarizing leases with Claude**

**Details to extract.** A list of the points a summary must cover, such as parties, rent and responsibilities. It is one of the two required inputs to the summarizing function; the other is the document's text as a string.

**Summarizing function.** In Anthropic's legal summarization example, the function that assembles a prompt out of the details, the summarizing instructions and the document. Python calls it `summarize_document()`. PHP writes `$summarizeDocument()`, C# writes `SummarizeDocument()`, and Java, Go and TypeScript all write `summarizeDocument()`.

**Extraction library.** The package that turns a PDF into text before summarization.

| Language | Library |
| --- | --- |
| C# | `PdfPig` |
| Go | `github.com/ledongthuc/pdf` |
| Java | `org.apache.pdfbox:pdfbox` |
| PHP | `smalot/pdfparser` |
| Python | `pypdf` |
| Ruby | `pdf-reader` |
| Rust | `pdf-extract` |
| TypeScript | `pdf-parse` |

**`get_llm_text(pdf_file)`.** The Python preparation function. After opening the file with `reader = pypdf.PdfReader(pdf_file)`, it performs three operations in sequence:

```python
text = "\n".join([page.extract_text() for page in reader.pages])
text = re.sub(r"\n\s*\d+\s*\n", "\n", text)  # page numbers
text = re.sub(r"\s+", " ", text)             # extra whitespace
```

**XML header.** A tag such as `<parties involved>` that wraps one section of the summary. The prompt asks for it with the sentence "Provide the summary in bullet points nested within the XML header for each section" and supplies a sample block.

**Post-processing.** Code that runs on Claude's reply. The tags mark where each section starts and ends, so this step can pull sections apart, and all summaries keep the same pattern.